# Handover note for the next on-call engineer: session storage

You are taking over our self-hosted Claude Managed Agents install on Kubernetes. Most storage questions come down to how session volumes behave.

Each session gets its own volume mounted at `/workspace`, 10 GiB under the chart's defaults. A session's sandbox pod can go away between messages, but the volume remains, which is why the next message finds the earlier files. A volume without a pod is normal.

The dispatcher, the component that polls the server for work and assigns sandbox pods, also deletes volumes. Expect these timings:

- **Archived session:** usually about 5 minutes. Archive only after the session's turn has ended.
- **Session ended by an error:** usually about 5 minutes.
- **Deleted session:** usually within 20 minutes.

When someone asks you to get rid of one session's files, archive that session. Do not count on `dispatcher.retentionDays`, the idle-cleanup setting, because the dispatcher is allowed to hold a volume past that number of days.

If nothing at all is being freed, look at the dispatcher's link to the server. Cleanup halts completely while the dispatcher cannot reach the server, and also while the server refuses the dispatcher's environment key.

Two storage cases sit outside the dispatcher's normal behavior. A storage class whose reclaim policy is `Retain` leaves the disk and its files in place after any deletion, and uninstalling the charts does not remove them either. Separately, some earlier releases kept the volumes of deleted sessions. An upgrade from such a release deletes those volumes permanently, so copy out whatever is still needed before upgrading.